**I'd like a single `rotateSecret()` helper for our Managed Agents sessions. Is there one PHP endpoint that handles every kind of token?**

Your helper needs two branches. In the Claude Managed Agents beta, an MCP OAuth credential stored in a vault rotates through `$client->beta->vaults->credentials->update`. A mounted GitHub repository's token rotates through `$client->beta->sessions->resources->update`. That second call uses the camelCase argument `authorizationToken`, although the key at session creation is snake_case `authorization_token`.

```php
// Vault credential
$client->beta->vaults->credentials->update(
    $credential->id,
    vaultID: $vault->id,
    auth: [
        'type' => 'mcp_oauth',
        'access_token' => 'xoxp-new-...',
        'expires_at' => '2026-05-15T00:00:00Z',
        'refresh' => ['refresh_token' => 'xoxe-1-new-...'],
    ],
);

// Mounted repository
$client->beta->sessions->resources->update(
    $repoResourceId,
    sessionID: $session->id,
    authorizationToken: 'ghp_your_new_github_token',
);
```